**No new agent activity, yet the session hasn't gone idle**

A dashboard shows a session as busy, but the agent has produced nothing for a while. One explanation in Claude Managed Agents (beta), when async tools are enabled, is that the agent has stopped following an error or a model refusal. The short scripts that it wrote to make its tool calls may remain open after the stop. Those leftover scripts alone can be what keeps the session's status at `running`.